**Q: A colleague told me Salesforce got APIs onto most of its really old products in well under a year. Did I hear that correctly?**

Yes. Salesforce reached 80 to 90% API coverage across its decades-old products in months instead of a year. That figure comes from the episode of Office Hours with Boris Cherny featuring Muralidhar Krishnaprasad, Salesforce's President and CTO, and Richard Pack, a Distinguished Architect at the company. Note that the stated coverage is a range, 80 to 90%, and not full coverage. In the same episode, the two guests describe thousands of Salesforce engineers running teams of agents with Claude Code.